Expected headers in a contacts CSV can go unrecognized because of the delimiter or because of an invisible prefix. Excel exports in Europe separate fields with `;`, so parsing is attempted again with a semicolon when commas fail to reveal the headers. Excel also saves a UTF-8 byte-order mark (BOM), which can make the first header appear as `\ufeffContact Name`. The remedy, applied to every CSV, is this setting:

```python
encoding='utf-8-sig'
```

Both explanations and both fixes come from `tres-import-contacts`, a skill in the TRES Finance plugin for Claude Code.